Storing a template like `https://portal.anthropic.com/enroll?enrollment_token=...` and filling it in yourself relies on a format that can change. So does splitting a returned link into pieces. To send an end customer to Anthropic's Verification Portal for their user profile, call `POST /v1/user_profiles/{id}/action_urls` on the Claude API with `action.type` set to `enroll_end_user`, and pass along, untouched, the `url` field of the `user_profile_action_url` object that comes back.